**Is there an HTTP header for the MCP version?**

*Writing an MCP client over Streamable HTTP, targeting `2026-07-28`. Version goes in a header or in the request?*

Both. In Model Context Protocol (MCP) version `2026-07-28`, every request declares its protocol version under the `io.modelcontextprotocol/protocolVersion` key of its `_meta` field. On the Streamable HTTP transport, that same value is also carried in the `MCP-Protocol-Version` header:

```
MCP-Protocol-Version: 2026-07-28
```

The header is an addition to the `_meta` key and not a substitute for it, and the two hold the same version string. So a request whose `_meta` declares `2026-07-28` carries `2026-07-28` in the header as well.